Two separate actions used to stand between a Claude user and a working MCP (Model Context Protocol) connector, the link that gives Claude context from a team's tools. An admin had to enable the connector for the organization, and afterward each person had to authorize it individually. That individual authorization is the step Anthropic set out to streamline with enterprise-managed authorization, which it announced in June 2026.